"Which of these actually switched?" asks a developer on a Java app that turns field notes from birdwatchers into tidy sighting reports. The build's dependency report shows more than one entry under the `com.anthropic` group, and the developer is about to look up the license of each one by hand for the app's About page.

One rule covers them all. With the Claude API Java SDK release that first uses API version `2026-10-21`, the license becomes the Apache License, Version 2.0 for every `com.anthropic` artifact. No artifact in that group is left out of the change.

For the About page, every upgraded `com.anthropic` entry gets marked Apache 2.0. Earlier versions of the SDK remain under the MIT License, so a branch of the app that hasn't upgraded keeps its MIT entries. The license change needs no edits to the Java code.